**Questions and answers on access in the ClickFunnels connector for Claude**

*What is the ClickFunnels connector?*
It is an entry in the Claude marketplace that joins Claude to a ClickFunnels account. With it, a user can view, create and update funnels, contacts, courses and store data through conversation.

*Who is able to set it up?*
A ClickFunnels account with team admin access is required to connect.

*Does Claude receive a password or an API key?*
The listing says that it receives neither. Connections are made via OAuth.

*Can Claude see every workspace in the account?*
Claude sees only the ones that the user picks. At connection time the user chooses exactly which workspaces Claude can access, and according to the listing Claude can never reach workspaces that were not authorized.

*How finely can permissions be set?*
They are set per category, as read/write permissions granted by the user when connecting.

*Are those choices applied once or continually?*
The listing states that access is scoped to the user's grants on every request. The selected workspaces and the category permissions together form the boundary for each thing that Claude does in the account.